Phrases such as "get rules", "load qodo rules" and "relevant standards" are the cues that one skill's description names for its use. The job behind those cues is to fetch the Qodo coding rules that bear on implementation, planning, refactoring or code review and then apply them. In the Claude marketplace plugin Qodo Standards, that skill is called `qodo-get-rules`.